**Organization policies are on by default**

A Claude Approvals organization policy, the `.claude/approvals.yml` file merged into the default branch of `claude-config`, is on by default. An invalid file therefore causes failures beyond the config repository: the **Claude Approvals** check fails in the organization's other repositories too. Observe mode, in which the check only shows what the rules would decide, gives no shelter from this failure.